A technical writer is drafting the system requirements for a Zoom app that places a live scoreboard over a sports commentator's own camera feed. She has to state which Zoom versions introduced the features it uses.

The version history in the Layers API reference of the Zoom plugin's zoom-apps-sdk skill (anthropics/knowledge-work-plugins) supplies the numbers for the Zoom Apps SDK Layers API. `drawWebView()`, which positions the app's off-screen webview in the Layers canvas, and `clearWebView()`, which hides it, arrived in Zoom client 5.10.6 with SDK 0.16.11+. Camera Mode, the overlay on a user's own camera feed, arrived in client 5.13.1 with SDK 0.16. `cameraModeMirroring` arrived in client 5.13.5 with SDK 0.16.

Because the scoreboard is a webview drawn in Camera Mode, she lists client 5.13.1 and SDK 0.16.11+, and raises the client version to 5.13.5 if the app uses `cameraModeMirroring`.